**The two parts of a markdown eval review file**

A markdown review file presents the proposed inputs of a Claude app's eval in two parts. First comes a table listing `id`, `tags`, `expected` and the path of any attached file. After it, each case gets its own section with the input text in a fenced block, whose fence is longer than any run of backticks in that text.

````markdown
| id | tags | expected | attached file |
|---|---|---|---|
| late-order | shipping | escalate | |

## late-order

```
My order is nine days late.
```
````